**Q: My Agent SDK loop gets every message type. How do I print only Claude's replies? I'm porting between TypeScript and Python.**

Filter the `query()` stream for assistant messages. The check and the content path differ between the two Claude Agent SDK languages.

TypeScript compares the `type` field, and the content is nested under `message.message`:

```typescript
if (message.type === "assistant") {
  console.log(message.message.content);
}
```

Python tests the class with `isinstance`, using `AssistantMessage` imported from `claude_agent_sdk`, and reads `content` directly:

```python
from claude_agent_sdk import AssistantMessage

if isinstance(message, AssistantMessage):
    print(message.content)
```

Put the check inside your `for await` or `async for` loop. When porting, remember that `message.message.content` in TypeScript corresponds to `message.content` in Python.